**Changing Claude Code settings with the mouse**

Clicking a value to change a setting became possible in Claude Code on September 14, 2026, with version 2.1.271, provided the session was in fullscreen mode. Scrolling the wheel moved through the list of settings, and whichever row the pointer rested on was highlighted. These mouse actions were added to the panel opened by the `/config` command.